**Q: I'd expect memory versions on Amazon Bedrock to be nested under each individual memory's URL. Is that how Claude Managed Agents lays them out?**

They are nested under the memory store instead. In the beta Amazon Bedrock Memory Stores API, memory versions have their own `memory_versions` path directly beneath the store, and no `{memory_id}` appears in it. Two GET requests read them:

```
GET /anthropic/v1/memory_stores/{memory_store_id}/memory_versions
GET /anthropic/v1/memory_stores/{memory_store_id}/memory_versions/{memory_version_id}
```

The first request lists memory versions. The second retrieves one version, identified by its `memory_version_id` together with the `memory_store_id` of the store that it belongs to.